# Pairing session: picking up a half-finished Claude stream

*Two engineers are handling a streamed refusal on the Claude API with the fallback credit beta, `fallback-credit-2026-07-01`. The feature lets a retry on a fallback model redeem a token from the refusal.*

**Ines:** I got three paragraphs of text and then a refusal. Where is the token?

**Tomás:** Read to the end of the stream. `fallback_credit_token` and `fallback_has_prefill_claim` both come in the final `message_delta`, under `stop_details`.

**Ines:** Found it. This request had no cache read, though.

**Tomás:** Then the token comes from partial output alone. The fallback model can continue the response with it, but nothing is credited.

**Ines:** Do I have to cut the refusal explanation out of `content`?

**Tomás:** No. When the token can continue the response, `content` is purely the model's output. The explanation sits in `stop_details.explanation`. You make three edits, and the order matters. First, drop every client `tool_use` block that lacks a `tool_result`. Second, drop any `fallback` block left by an earlier server-side fallback. To keep that block in place, you have to send a `server-side-fallback` beta. Third, if the last block is `text`, strip its trailing whitespace.

**Ines:** We have thinking enabled. Will the continuation think first?

**Tomás:** Only if the partial output ended with a server or MCP tool result. Yours ends in text, so the fallback model resumes the text directly.

**Ines:** And if the retry is refused as well?

**Tomás:** Check its final `message_delta` the same way. A refused retry can return a new token.